`denyRead: ["/"]` in Anthropic Sandbox Runtime (srt) denies each directory in `/` on Linux, apart from `/proc`, `/dev` and `/sys`.

```json
{
  "filesystem": {
    "denyRead": ["/"]
  }
}
```

A symlink in `/`, such as `/bin` or `/lib` on a usr-merged system, gets no mount of its own, because what it leads to is denied together with the directory that holds it.